**Q: Someone told me `"drop_block"` fixes multi-model chats with separate system prompts, but we don't run adaptive thinking. Are we stuck?**

You have another route. `"drop_block"` is a value of `prefix_mismatch_behavior`, the Claude API field that controls how a failed preserved-thinking prefix check is handled, and it needs `adaptive` thinking. The prefix check verifies that the conversation before a replayed `thinking` block is unchanged, and it fails where one Claude model checks another's blocks while the two have different `system` or `tools`. Since `"drop_block"` is unavailable to you, give all the models in the conversation one shared `system` and one shared `tools` list, and delete all earlier thinking a single time as part of that move.